**Replacing a hand-kept activity spreadsheet**

An operations engineer at a bike-sharing company asks each team to note its Claude activity in a shared spreadsheet, which is always out of date. She wants one automated source that covers the whole organization.

The Activity Feed of the Compliance API provides organization-wide activity events, and any key with the `read:compliance_activities` scope can read it. The endpoint is:

```
GET /v1/compliance/activities
```

The scope decides access. Both key types used by the Compliance API work with the feed: Compliance Access Keys (`sk-ant-api01-...`), created in claude.ai, and Console Admin API keys (`sk-ant-admin01-...`), created in the Claude Console. A Claude API key (`sk-ant-api03-...`) or an Analytics API key doesn't work with the Compliance API.

The Compliance API has to be enabled first and should stay on, because new activity isn't recorded while it is off.